**What goes inside `{"role": "system"}` during a conversation**

A `{"role": "system"}` entry appended partway through a Claude API conversation is called a mid-conversation system message, and it works on supported models only (Claude Sonnet 5 is not one). Its contents depend on the change. A new instruction is sent as the message's text. A new tool, or a changed definition for an existing one, is sent in a `tool_addition` block. That block requires the `inline-tools-2026-09-15` beta header and a platform that accepts the header, and in some cases it still causes a prompt cache miss.